Lena is packaging her first Claude Code plugin for a research lab. She has her event-triggered checks written and is unsure how to lay out the file that ships them inside the plugin.

According to the plugin-dev hook-development skill, plugin hooks go in `hooks/hooks.json` and use a wrapper format, which is specific to plugins. The `hooks` field is required and contains the actual hook events, such as PreToolUse, Stop and SessionStart. The `description` field is optional and briefly explains the hooks. The skill's example:

```json
{
  "description": "Validation hooks for code quality",
  "hooks": {
    "PreToolUse": [
      {
        "matcher": "Write",
        "hooks": [
          {
            "type": "command",
            "command": "${CLAUDE_PLUGIN_ROOT}/hooks/validate.sh"
          }
        ]
      }
    ]
  }
}
```

Lena can drop `description`, but she must keep the outer `hooks` field.